**Writing the Merkle check for Access Transparency inclusion proofs. Does `hashes` start at the root and walk down?**

It runs the other way. In a `transparency_log_inclusion_proof` response from the Compliance API's beta transparency log, `hashes` is an array of base64 strings holding the sibling hashes of the audit path, ordered from the leaf up to the root. The first entry is nearest your event, and the last is nearest the root.

```json
"hashes": [
  "mUdyOWMp0zXIq0CDMvSYDUSBl9yAvnTZzdm51RwWpUM=",
  "yR6tDHkAhKvdQSLqQATVjXOo4GM3FDyiKF2XCKTtMUI=",
  "..."
]
```

The response does not include the event itself. You check the proof against the event bytes you fetched from the Activity Feed, which ties the result to the copy of the event you actually hold.